This import line works only with `mcp` 1.24 or newer:

```python
from mcp.client.streamable_http import streamable_http_client
```

Earlier releases of the Python MCP SDK called the function `streamablehttp_client`. Both the declaration script and the self-hosted worker use the import when exposing a Model Context Protocol (MCP) server as custom tools in Claude Managed Agents (beta). To get a suitable version along with the Anthropic SDK's `mcp` extra, run `pip install "anthropic[mcp]" "mcp>=1.24"`.